**Q: My understanding is that every thread in a redesigned Claude project gets both the project's instructions and its memory. Is that accurate?**

Only partly. In the redesigned Claude projects, announced in beta for Team and Enterprise plans on November 30, 2026, every new thread (a separate piece of work that Claude runs within the project) starts from the project's instructions. The memory is something Anthropic attributes specifically to cloud threads: they also draw on the project's memory, so they already know what you have decided. Cloud threads have one more property, which is that they keep working after you close your laptop.